**Checking my buffer math for sending YUV420 video through the Zoom Video SDK: the U and V planes are each a quarter the size of Y, correct?**

Yes. YUV420 (I420) is a planar format with a brightness plane, Y, and two color planes, U and V. The Y plane holds width × height bytes, and U and V each hold a quarter of that. The Windows Send Raw Video example in the partner-built Zoom plugin (anthropics/knowledge-work-plugins) therefore sizes one whole frame as the Y plane plus two color planes:

```cpp
size_t ySize = width * height;
size_t uvSize = ySize / 4;
size_t frameSize = ySize + uvSize * 2;
```

The example uses `frameSize` to locate a given frame in a raw YUV file.